An indie developer is prototyping an agent that reorganizes her podcast archive. She made shell commands wait for approval, but she hasn't built an approval screen, and copying event IDs into a script for every command is slowing down her tests.

Claude Managed Agents (beta) sessions can be answered interactively from a terminal with this command:

```bash
ant beta:sessions connect
```

It shows the tool call that is waiting. When she allows or denies it, the command sends the `user.tool_confirmation` event, which is the same event that an application sends to answer a paused call.

The calls that need such an answer are those whose `evaluated_permission` is `ask`. That outcome arises under the `always_ask` permission policy, or under `auto` when the server reaches no determination. An allowed file move then runs, and a denied one does not.